Local session transcripts in Claude Code record more as of version 2.1.300. For each API request they now also store the system prompt, the tools and the parameters. The changelog gives the reason for the change: a transcript that the user chooses to share can reproduce a request exactly.